**Design note: where tokens go once Claude is running on usage credits**

On Claude Pro, Max, and Ultra, work beyond the plan's included limits can continue on usage credits, billed at standard API rates. Credits apply to all tokens processed, so the way a workflow is arranged affects its cost.

*Project content is billable input.* A document kept in project files counts toward context when a conversation uses it, and those tokens draw on credits like any others. Project knowledge is still the recommended home for documents that are referenced often, in preference to uploading them again each time.

*Research mode can spend faster.* Credits apply to Research once the included limits are exceeded. Because a Research session performs multiple searches and comprehensive analysis, it may consume tokens more quickly.

*Model choice changes the rate.* Anthropic recommends its most efficient Haiku model or the most recent Sonnet model for most tasks, since their token costs are lower than those of Opus models.

*Conversation scope changes the volume.* Opening a fresh chat for each new topic keeps the context window small.

*Timing decides whether credits are needed.* On a plan with a session limit, scheduling intensive work around the five-hour usage windows uses included capacity first.

*Caps bound the experiment.* Begin with a conservative spending cap and adjust it as real needs become clear.

To see whether these choices are working, open Settings > Usage. The dashboard there shows real-time consumption with included usage and credit consumption clearly told apart, and you can also follow month-to-date credit costs and review past usage history.